**The LocalDNS test from our self-hosted Claude Managed Agents release docs came back positive on an AKS pool that's already in service. Do I have to build a new pool?**

No, you can update the one you have. LocalDNS, the per-node DNS proxy, keeps sandboxes from starting in `closed` and `gateway` egress modes when they can reach it. Save Microsoft's LocalDNS configuration template as `localdns.json`, set its top-level `mode` to `Disabled`, and run this with your own names:

```bash
az aks nodepool update --resource-group my-group --cluster-name my-cluster --name mypool \
  --localdns-config ./localdns.json
```

Plan the timing, since the update reimages the pool's nodes. Commands that are running get stopped, while the sessions' `/workspace` files are kept.